Managing Model Router configurations in a Runway Dev account involves creating, retrieving, listing, updating and deleting them, and a coding agent has one tool for each operation: `create_model_router`, `get_model_router`, `list_model_routers`, `update_model_router` and `delete_model_router`. Only the listing tool uses the plural form in its name. All five belong to Runway Dev, the Claude marketplace plugin for developers integrating generative media through Runway's API.